**Keeping row-by-row arithmetic away from the model**

About 4,400 output tokens went to manual addition when Claude Opus 5.5 at medium effort totaled a year of payouts by asking for one page after another, as measured in a Claude Cookbook on latency from November 2026. Each page needed its own request from the model, and the model summed all the rows itself. To avoid that cost on the Claude API, have code retrieve the pages and hand back just the total. Programmatic tool calling does this: the model writes a script, the script calls the tool, and only its printed output reaches the model.